Requests in a screenplay feedback app are assembled by several Go functions: one adds reviewer instructions, another adds the script, and a third adds the writer's earlier notes. None of them knows whether its piece will end up last, so none can decide where the "reuse up to here" marker belongs.

The Claude Go SDK can make that choice itself. Prompt caching normally means setting `CacheControl` on a specific block, as in this system prompt:

```go
System: []anthropic.TextBlockParam{{
    Text:         reviewerInstructions,
    CacheControl: anthropic.NewCacheControlEphemeralParam(),
}},
```

As an alternative, `MessageNewParams` has a top-level `CacheControl` field of its own. When that field is set, the cache marker is placed automatically on the last cacheable block of the request. The screenplay app can set it once, where the final `MessageNewParams` is built, and leave the three functions free of placement logic.